**Using a custom connector that your Owner added**

Once an Owner has added a remote Model Context Protocol (MCP) server to a Team or Enterprise organization as a custom connector, members still authenticate one by one before Claude can use it for them. Each person opens the connectors page and looks for the Owner's connector, which is usually, though not always, marked "Custom." The step that signs the member in and makes the connector usable is clicking "Connect."